**Planning note: reporting on a Claude Code and Claude Cowork rollout**

**Goal.** Give team leads a set of charts that show how the organization is adopting Claude Code and Claude Cowork.

**Tool.** Analytics chat in Claude, available on the Enterprise plan to accounts with analytics dashboard access. It takes plain-language questions about the organization's usage and returns a chart, table, or stat card with a short summary.

**Questions to ask.**

- "Show me Claude Code adoption"
- "What percentage of our users are using Claude Code?"
- "Show me Cowork adoption"
- "Which connectors are Cowork users using?"
- "Which connectors are being used?"
- "Which skills are being used most?"

The first four concern the two products directly. The last two cover connector and skill use in the organization.

**Distribution.** Team leads do not need dashboard access to see the results. When Claude returns a chart, the person running the report hovers over it, clicks to download it, and shares the exported file.

**Constraints.**

Analytics chat always reports on the organization that the user is signed into. A chart that sets this organization's Claude Code adoption beside another organization's cannot be produced, because cross-organization comparisons aren't available.

Connectors are a topic that analytics chat reports on, but they are not usable inside it. Web search and file uploads are also unavailable there. Work unrelated to usage data belongs in a regular Claude conversation, which Claude suggests when such a question comes up in analytics chat.